# `traces.max_content_bytes` in the Anthropic SDK

`traces.max_content_bytes` is the Anthropic SDK setting for the OpenTelemetry content limit, which caps how much content each span holds in Full content mode (the mode that includes prompts and responses). The limit is 0.75 MB by default. Several SDK languages spell the setting differently:

```text
TypeScript, Java, PHP: traces.maxContentBytes
C#:                    Traces.MaxContentBytes
Go:                    option.WithOpenTelemetryTracesMaxContentBytes()
```